Four engineers working for more than a quarter is what one massive code migration would historically have required. One person did it in three weeks. The comparison is Andy Fang's, given in an Office Hours interview with Boris Cherny, the creator of Claude Code, as he described what had happened after Claude was adopted across the company he co-founded, DoorDash.